Keep-tail compaction on the Claude API (beta header `compact-2026-09-04`) summarizes older turns, keeps recent ones verbatim, and works with these model IDs:

- Opus: `claude-opus-5-6`, `claude-opus-5-5`, `claude-opus-5`, `claude-opus-4-8`, `claude-opus-4-7`, `claude-opus-4-6`
- Sonnet: `claude-sonnet-5-6`, `claude-sonnet-5-5`, `claude-sonnet-5`, `claude-sonnet-4-6`
- Haiku: `claude-haiku-5-5`
- Fable: `claude-fable-5-2`, `claude-fable-5-1`, `claude-fable-5`
- Mythos: `claude-mythos-5-2`, `claude-mythos-5-1`, `claude-mythos-5`, `claude-mythos-preview`

The two Amazon Bedrock routes each support a smaller subset of this list.